Zapier's product marketing team uses Claude extensively for customer-facing content, ranging from blog posts to social media and keynote presentations. Anthropic's Claude Enterprise case study on Zapier says the team also built automated workflows with three steps: Claude drafts the content, saves it to Google Docs, and then notifies team members in Slack so they can review it.